**`$.ui.open` in a Claude Code mod**

`$.ui.open` makes a pane appear in Claude Code, under an `id` that the mod chooses. A pane is a sidebar or framed region for the mod's own content. Opening it draws nothing, so the mod also needs a `ui.render` hook that filters on `{ component: 'Pane' }` and checks that `e.requestId` is its own `id`. In JavaScript:

```javascript
await $.ui.open({ id: 'hello-tabs' })
```

```javascript
on('ui.render', { component: 'Pane' }, async ($, e, next) => {
  if (e.requestId !== 'hello-tabs') return next(e)
  const { Text } = $.ui.resolve(e)
  return Text({ children: ['This is the first tab.'] })
})
```